Brand materials and style preferences are the required context when Claude creates an interactive PDF form, a PDF that recipients complete in their PDF reader. The user uploads files such as a branding guidelines PDF or an event flyer PDF. With these references, Claude can match colors, text or layout, so the finished form feels cohesive with the rest of the user's materials.